A freelance consultant who runs outreach for small clients has no trouble producing emails quickly. Her problem is silence from the accounts that matter most. She wants to know whether AI-drafted messages draw replies or merely save typing.

One customer in Anthropic's story about Apollo, the sales engagement platform, spoke to both points. Jesse D'Agostino of Growth Marketing Firm used Apollo.io's AI Copywriter, the tool that writes outbound messages and that ran on Claude 3.5 Haiku as the story described it. He said: "Apollo.io's AI Copywriter tool has saved me countless hours by actually writing emails that get responses. My engagement rates jumped about 20% with key accounts since implementing these tools." The roughly 20% rise is his own report and applies to his key accounts.